**Letting someone else read a thread from a personal Claude project**

A Claude user on a Pro or Max plan who wants another person to read a thread from a personal project can send that person a link to it. This capability arrived in beta, according to a Claude changelog entry dated November 13, 2026. The entry is named "Share project threads by link," and the beta it describes covers the Pro and Max plans.